**Values going in versus values coming out: the Snowflake SQL API v2**

A value sent as a binding and the same value returned in the response's `data[]` array are both strings, but their encodings do not always match. The comparison below comes from the snowflake-api skill's endpoint reference in Anthropic's claude-tag-plugins repository.

| Kind | As a binding | In `data[]` |
|---|---|---|
| Date | `DATE`: milliseconds since epoch | days since epoch |
| Time, LTZ and NTZ timestamps | `TIME`, `TIMESTAMP_LTZ`, `TIMESTAMP_NTZ`: nanoseconds since epoch | seconds with 9 decimal places (since midnight for `time`) |
| Timestamp with zone | `TIMESTAMP_TZ`: `"<nanoseconds-since-epoch> <offset-minutes>"` | seconds, a space, then an encoded offset from which 1440 is subtracted |
| Numbers | `FIXED` (INTEGER/NUMBER), `REAL` (FLOAT): decimal string | numeric string |
| Binary | `BINARY`: hex-encoded string | hex string |
| Boolean | `BOOLEAN`: `"true"` / `"false"` | `"true"` / `"false"` |

A date returned as `"18262"` days would therefore be bound as `{"type": "DATE", "value": "1577836800000"}`. On the way in there is a shortcut: `TEXT`, the raw-string type for VARCHAR, can carry a human-readable date or time literal whose format Snowflake auto-detects. A batched `INSERT ... VALUES (?)` takes a JSON array of strings as its `"value"`.

On the way out, `DATE_OUTPUT_FORMAT`, `TIME_OUTPUT_FORMAT` and `TIMESTAMP_*_OUTPUT_FORMAT` do not alter the raw `data[]` encoding, since they apply only to cast-to-string. Like all session parameters, they are passed as strings in `parameters`, alongside `TIMEZONE` (the session timezone for `TIMESTAMP_LTZ` and `CURRENT_TIMESTAMP`, account default), `BINARY_OUTPUT_FORMAT` (`HEX` by default, or `BASE64`), `QUERY_TAG` (audit text shown in `QUERY_HISTORY.QUERY_TAG`, default `""`) and `STATEMENT_TIMEOUT_IN_SECONDS` (a server-side hard cap on runtime).